A data engineer at a travel company, where everything lives in Google Cloud, has been asked to host the shopping agent from Anthropic's commerce-agents repository in the company's own project, using the Agent SDK runtime. She has set one switch and wonders what else is required.

Three variables are required for GCP Vertex AI: `CLAUDE_CODE_USE_VERTEX=1`, `ANTHROPIC_VERTEX_PROJECT_ID` and `CLOUD_ML_REGION`. They go into `options.env`, from which the Claude Code CLI that the SDK starts picks its platform. Authentication uses Application Default Credentials. Model ids are first-party ids with `@` before a date, as in `claude-haiku-4-5@20251001`. `ANTHROPIC_VERTEX_BASE_URL` is optional.

```python
options, toolset = make_options()
options.env.update({
    "CLAUDE_CODE_USE_VERTEX": "1",
    "ANTHROPIC_VERTEX_PROJECT_ID": "your-project",
    "CLOUD_ML_REGION": "your-region",
})
```